`context.callAgent` gives a listener (an event-driven TypeScript script) in the email-agent demo of Anthropic's claude-agent-sdk-demos repository a structured answer from Claude. It takes a `prompt`, a `schema` and an optional `model`. The `schema` is a JSON Schema of `type: "object"` with `properties` and `required`, and the type parameter is a TypeScript interface that matches it. The `smart_classifier` example passes `"haiku"` for fast classification.

```typescript
const classification = await context.callAgent<ClassificationResult>({
  prompt,
  schema,
  model: "haiku" // Fast classification
});
```